**Monitoring Claude without building a new dashboard**

A security operations manager at a shipping firm is about to ask an engineer to write a custom script that pulls Claude activity into the team's monitoring tools. He would rather not maintain it.

Security and compliance platforms have already built integrations on the Claude Compliance API, so teams can monitor Claude activity inside tools they already use. Five of the available options are Willow (agent identity and governance), WithWings (agent discovery and drift detection in Claude Enterprise), Wiz (discovery of AI projects, models, and users), Zenity (inventory of agents and MCP servers), and Zscaler (prompt visibility and data loss prevention).

The Compliance API is available to Claude Enterprise plans and Claude Platform customers. On Claude Enterprise, only the Primary Owner can enable it, under Organization settings > API. The team then creates an access key and connects its chosen platform.